To shorten a hotel housekeeping scheduler, a developer merged "the agent went quiet" and "the session is over" into one Go `case` with a single exit. Since then, the scheduler quits whenever a supervisor's sign-off is pending.

Those two Claude Managed Agents events follow different rules in the Go SDK stream loop. `anthropic.BetaManagedAgentsSessionStatusTerminatedEvent` always ends the loop. `anthropic.BetaManagedAgentsSessionStatusIdleEvent` ends it only when the stop reason is something other than `"requires_action"`, the value meaning that the session is waiting on the client.

```go
events:
for stream.Next() {
    current := stream.Current()
    switch event := current.AsAny().(type) {
    case anthropic.BetaManagedAgentsSessionStatusIdleEvent:
        if event.StopReason.Type != "requires_action" {
            break events // conditional exit
        }
    case anthropic.BetaManagedAgentsSessionStatusTerminatedEvent:
        break events // unconditional exit
    }
}
```

The `events:` label belongs on the `for stream.Next()` line. A bare `break` in Go would leave only the `switch`, whereas `break events` leaves the loop.